**Scopes and Append offline_access for a gateway or Amazon Bedrock proxy**

**Scopes** and **Append offline_access** are **Connection** page fields that control whether Claude Code's browser sign-in to a gateway or Amazon Bedrock proxy, used instead of the Entra broker, stores a refresh token. To store none, fill in **Scopes** without `offline_access`. If **Bearer token** is **Access token**, also turn off **Append offline_access**. Developers then sign in again each time the token expires. A change to **Scopes** also applies to Claude Desktop.